**Q: Marketing is moving our site to `app.example.com`. Safe to update the homepage on our live Sign in with Claude app today?**

Only if you can accept an interruption for regular users. On a live OAuth app in the Sign in with Claude beta, a new homepage hostname limits sign-in to test users until Anthropic approves it. The rule covers adding, removing, or changing the hostname, and a subdomain counts, so going from `example.com` to `app.example.com` triggers it, as does adding or dropping `www.`.

Undoing the edit isn't a way out, because changing the hostname back doesn't lift the limit. The best time to finalize the hostname is before you publish the app in the Claude Console.